**Q: First time trying this. How do I submit several Claude prompts together as one asynchronous job from TypeScript?**

Call `client.messages.batches.create()` from `@anthropic-ai/sdk`, which uses the Claude Message Batches API. Pass a `requests` array in which every entry has a `custom_id`, your own label for that request, and a `params` object holding Messages API parameters.

```typescript
import Anthropic from "@anthropic-ai/sdk";

const client = new Anthropic();

const messageBatch = await client.messages.batches.create({
  requests: [
    {
      custom_id: "request-1",
      params: {
        model: "claude-opus-5-6",
        max_tokens: 16000,
        messages: [{ role: "user", content: "Explain how tides work" }],
      },
    },
  ],
});

console.log(messageBatch.id, messageBatch.processing_status);
```

Add more entries to the array for more prompts. The object you get back describes the batch: `id` identifies it for later calls, and `processing_status` reports where it stands.